"Missing DLL" errors are one of the common deployment issues that the Zoom plugin's deployment guide lists for Zoom Windows Meeting SDK apps. Their cause is that the Microsoft Visual C++ (VC++) runtime libraries were not included with the app. The guide's fix is to copy all required runtime DLLs to the app directory.